Moving a Python service from Amazon Bedrock to Claude Platform on AWS removes one convenience: the automatic `us-east-1` region. `AnthropicBedrock` uses that region as a fallback, while `AnthropicAWS`, the client for Anthropic's own service on AWS infrastructure, never picks a region on the developer's behalf. With no region available, building the client throws an error and no request goes out. The fix is to give the region as a constructor argument or to set the `AWS_REGION` environment variable.